Authentication details for an MCP server do not travel with the server's declaration in Claude Managed Agents (beta). A developer whose Claude Agent SDK code configured and authenticated everything in `mcp_servers` (TypeScript: `mcpServers`) has to separate the two parts. The agent carries the declaration of each server. Credentials are provided at the session level, and the mechanism for providing them is a vault.